Bringing Snowflake, which holds its clients' data, into the same Anthropic commitment let one marketing agency pay from a budget that was already approved and scale Snowflake usage quickly. That agency was Power Digital, a five-year Snowflake customer, and it made the expansion in 2026 through Claude Marketplace. "We've centralized so much of how we run on Claude, and we manage hundreds of tools across the company," said John Saunders, its Senior Vice President, Innovation. According to Saunders, the contract was being drawn up already when Power Digital asked.